**No state-lock block (QuickDesign narrative-arc reference)**

The QuickDesign skill's narrative-arc reference, in the anthropics/claude-plugins-community repository, tells Claude not to add a state-lock block to the prompts of a multi-segment video. Such a block would be extra prompt text for fixing the state of props. The reference's reasoning is that the action line, the one line prescribing what happens in a segment, "already constrains props by what it includes/excludes." It also warns that when a segment's desired state conflicts with the reference image, the reference image wins over the action description.